**New here, and most of my work isn't in English. Will the documents Claude makes come out properly in another language?**

Claude provides full support for multiple languages when you use code execution and file creation, the feature that generates Excel, PowerPoint, Word and PDF files from a chat. The support covers two places: the user interface you work in and the files Claude generates. Those files come with proper formatting and regional standards. As with any file request, be specific about the structure, content and formatting you want, including the language, and expect that you may need to review and refine the output to meet your exact requirements.